**Got the `code` back from Zoom. What request turns it into tokens?**

A form-encoded POST to `https://zoom.us/oauth/token`. As the OAuth guide in the partner-built Zoom plugin shows for User Authorization OAuth, the body carries `grant_type=authorization_code`, the `code` and the `redirect_uri`. Two headers go with it: `Content-Type: application/x-www-form-urlencoded`, and `Authorization: Basic` followed by the base64 encoding of `CLIENT_ID:CLIENT_SECRET`. The guide's example uses `axios` for the request and `qs` (the `query-string` package) for the body:

```javascript
const response = await axios.post(
  'https://zoom.us/oauth/token',
  qs.stringify({
    grant_type: 'authorization_code',
    code: code,
    redirect_uri: process.env.ZOOM_REDIRECT_URL
  }),
  {
    headers: {
      'Authorization': `Basic ${Buffer.from(
        `${process.env.ZOOM_CLIENT_ID}:${process.env.ZOOM_CLIENT_SECRET}`
      ).toString('base64')}`,
      'Content-Type': 'application/x-www-form-urlencoded'
    }
  }
);
```